**Which platform keeps its Claude Desktop settings when a key is too new**

Settings stay in place on one platform when an older Claude Desktop version receives a managed key it doesn't know. Windows and Linux can turn off settings, including the connection, under certain conditions, whereas macOS does not, because the app there never sees the key. Administrators should still expect the device changes that come with any profile, such as shell commands in Code sessions reaching no host when **Allowed egress hosts** is **Not set** and the local configuration remains in place.